A header value such as `00-1d5dcf464f37ba0cf3357bef68d5319e-a33e2f3d458804bc-03` on a Claude API request reads in four parts. After the leading `00` comes the trace ID, then the span ID of the `anthropic` SDK's OpenTelemetry span, then the flags. A final `03` combines bit 0 (sampled) with bit 1 (the trace ID is random). The Claude API reads these IDs and places its SERVER span under the SDK's span, so both land in one trace. This beta mechanism uses the header named `traceparent`.